**Claude Duet: which devices, which plans, which countries?**

Four platforms carry Claude Duet, Anthropic's proactive agent: iOS, Android, Mac, and the web. The eligible plans are Pro, Max, Ultra, and Team, and it is available to all subscribers on them, with one regional exception. Anthropic's announcement of December 10, 2026 excluded the EEA, the UK, and Switzerland, and the company said on that date that it was working to add support there. A Max subscriber in Switzerland or a Pro subscriber in the UK therefore did not have access when Claude Duet left research preview. Team plans also had a separate start date, December 17, 2026, which Team owners can move earlier, and owners can also keep Claude Duet off.